**Restarting a preview server blocked by a hardcoded port**

Three fixes are available when a Claude Desktop Code tab preview server stays stopped over a port conflict: free the port, take the hardcoded value out of the script, or change `port` in `.claude/launch.json` to match the script. The problem arises when an `npm`, `yarn`, `pnpm`, or `bun` script hardcodes a port that is in use, `runtimeArgs` doesn't pass the port, and the entry leaves `autoPort` unset. A fourth option helps only if the script reads the `PORT` environment variable, and that option is adding `"autoPort": true`.